A marketing director at a Fortune 500 appliance maker works in Claude every day. She has grown tired of making calls about AI marketing on instinct and wants data behind them, ideally without leaving the assistant she already uses.

The Bluefish plugin is aimed at that need. It is listed in the Claude marketplace at claude.com/marketplace/plugins/bluefish, under the tagline "Agentic Marketing for the Fortune 500". Its listing describes the purpose in one sentence: "Ground every AI marketing decision with Bluefish data, directly in Claude." The Bluefish data comes into Claude itself, which is where she already does her work.

To get it, she opens the Bluefish page in the marketplace and selects the "Add to Claude" link, which opens in a new tab.